`aws/aws-sdk-php` and `google/auth` are extra Composer packages for two cloud clients in the Anthropic PHP SDK. The first lets `MantleClient`, the client for the Messages-API endpoint on Amazon Bedrock, read AWS credentials from the environment. The second is required by `Vertex\Client`, which reaches Claude on Google Vertex AI. Each is added with its own command:

```bash
# Amazon Bedrock (MantleClient)
composer require aws/aws-sdk-php

# Google Vertex AI (Vertex\Client)
composer require google/auth
```